**Deleting a scheduled task**

**Delete** removes a Claude Code cloud scheduled task (formerly a routine, in research preview). It sits in the menu next to the task's name on the detail page, the same menu that holds **Edit**. Deletion can also happen without you: if a task turns itself off, as it does after a one-off run, and stays off for 30 days, it may be deleted automatically.